**From booking only to booking and reading: extending a Claude agent**

A calendar agent on the Claude API starts out able to create events, and you now want it to read a day's schedule as well. Describe the new ability with a name, a sentence saying what it does, and a schema that requires a date. Then put that definition next to the existing `create_calendar_event` definition in the `tools` array, as this Python code does:

```python
tools.append({
    "name": "list_calendar_events",
    "description": "List all calendar events on a given date.",
    "input_schema": {
        "type": "object",
        "properties": {"date": {"type": "string", "format": "date"}},
        "required": ["date"],
    },
})
```